**Signing in versus being added: two SSO decisions in Claude**

Once single sign-on (SSO) is set up for a Claude Team plan, Enterprise plan or Claude Console organization, two decisions remain. One governs how existing users log in, and the other governs how people become members. Both are made on the **Organization and access** settings page, in different sections.

The login decision sits in the **Authentication** section, which holds the toggles **Require SSO for Claude** and **Require SSO for Console**. An organization may enable one of them or both. Where SSO is required, users must log in to their Claude or Console accounts through "Continue with SSO." Where it is left optional, they choose between "Continue with SSO" and "Continue with email."

The membership decision, called provisioning, sits in the **User provisioning** section. An organization that changes nothing stays on **Invite only**, the default, in which users are added and removed directly in the Claude or Console settings.

Just-in-Time (JIT) provisioning automates the adding. It relies on the Identity Provider (IdP), the company's service for logging in to third-party applications. A person assigned to the Anthropic app in the IdP is provisioned automatically the first time they log in, and by default gets the User role. Among the automated options JIT is the simplest, because selecting "Just-in-Time (JIT)" as the provisioning mode is the only configuration it requires.